**I'm annotating our list of Claude API routes with their retention and HIPAA status. Which routes get the Managed Agents async tools note?**

Three endpoints are covered by the data handling terms for async tools in Claude Managed Agents (beta):

- `/v1/agents`
- `/v1/sessions`
- `/v1/environments`

The note for all three has two parts. First, the feature is not eligible for HIPAA, a status that applies to every Managed Agents sub-feature. Second, it is not eligible for zero data retention (ZDR), except for self-hosted Managed Agents under Legacy ZDR.

Async tools let an agent keep working while its tool calls run, and you enable them when you create a session, but the terms name the agents and environments endpoints alongside sessions. You can also record that sessions are stateful resources whose transcripts persist until you delete them.